**Pattern syntax and limits for Claude Tag channel rules**

The pattern in a Claude Tag channel rule, which attaches a bundle to Slack channels by name, is written in lowercase with two wildcards. `*` matches any run of characters, and `?` matches exactly one character. Each scope (the **Slack** page or a workspace, for example) holds up to 50 channel rules. A rule that carries more than one bundle counts once for each bundle, so a rule with three bundles uses three of the 50.